**`output_config.effort`: names, default and order of testing**

`output_config.effort` selects one of five effort levels on Claude Sonnet 5.6. Java and PHP spell it `outputConfig.effort`, and C# and Go spell it `OutputConfig.Effort`. Its default is `medium`, which is also the suggested place to begin. The exception is code that previously ran without thinking, which should begin at `low`. Leave `max` until the end: it can consume many more tokens with no better result, or it can reach `max_tokens` and return no text.